For writing, running, editing and analyzing end-to-end tests, the Claude marketplace on claude.com lists a plugin named mabl. What the plugin supplies is mabl's MCP server. Those four activities form the tagline shown under the plugin's name on its marketplace page, directly above the link labeled "Add to Claude".